Connecting Zoom Phone calls to CRM records, according to the partner-built Zoom plugin for Claude, takes five steps. Users or admins are first authenticated through OAuth, and Zoom Phone is then embedded in the CRM's side panel. Third, events from Smart Embed are captured and correlated to records in the CRM. The fourth step pulls call history and call element details from the Phone APIs, and the last one stores call outcomes, notes, and follow-up tasks. This sequence is the core architecture of the guide "Zoom Phone Smart Embed CRM Integration" in the anthropics/knowledge-work-plugins repository.